Priya manages a scheduling app at a small clinic-software company. Every Monday she has a pile of usage numbers and wants someone to tell her what moved and what to do about it.

The metrics-review skill is built for that job. It belongs to the Product Management plugin in Anthropic's GitHub repository anthropics/knowledge-work-plugins, and it reviews and analyzes product metrics, identifies trends and surfaces actionable insights. The plugin is designed primarily for Cowork, Anthropic's agentic desktop application, and it also works in Claude Code. It installs with two commands:

```
claude plugin marketplace add anthropics/knowledge-work-plugins
claude plugin install product-management@knowledge-work-plugins
```

The skill is invoked in this form:

```
/metrics-review $ARGUMENTS
```

The argument is a time period or a metric focus. Priya could name last week as the period, or name a single metric such as retention.